**Testing the service logon right before rollout**

*Can I find out ahead of time whether our Windows policy will block Claude Desktop's workspace VM, or do I wait for users to complain?*

You can test first. Run Claude Desktop's readiness check as an administrator on a device that has Virtual Machine Platform enabled. Before rollout, pick a device that your policy applies to. The same check works on a device that is already affected.

Read the **VM service logon right** line. It reports on `S-1-5-83-0`, the SID of the `NT VIRTUAL MACHINE\Virtual Machines` group that the virtual machine's account belongs to. When the group lacks the **Log on as a service** right or is denied it, the line reads one of these:

- "SeServiceLogonRight not granted to S-1-5-83-0"
- "SeDenyServiceLogonRight is set for S-1-5-83-0"